**How do I list only one folder of memories?**

*I'm new to memory stores in Claude Managed Agents. Mine holds `/notes/a.md` and also `/notes_backup/old.md`. I want the notes but not the backups. How do I filter?*

Pass `path_prefix` to `memories.list`, and end the value with a slash. A memory store (public beta) addresses each text file by its path, and the prefix scopes the listing to part of that tree. The value `"/notes/"` matches `/notes/a.md` and does not match `/notes_backup/old.md`, which is the split you want. In the Python SDK:

```python
for m in client.beta.memory_stores.memories.list(store.id, path_prefix="/notes/"):
    print(m.path)
```

Include the trailing slash whenever you scope a listing to a folder.